A log-triage bot needs a loop that runs tools and reminds its fast model, once, to seek guidance. The advisor tool (beta, Claude Messages API) lets that executor consult a stronger advisor model. This Python loop assumes your own `NUDGE_TEXT` reminder string, `run_your_tools` function returning `tool_result` blocks, and initial `messages`:

```python
client = anthropic.Anthropic()
NUDGE_TURN = 2
MAX_TURNS = 10
tools = [{"type": "advisor_20260301", "name": "advisor", "model": "claude-opus-5-6"}]  # plus your tools
advisor_called = False

for turn in range(1, MAX_TURNS + 1):
    response = client.beta.messages.create(
        model="claude-haiku-5-5",
        max_tokens=4096,
        betas=["advisor-tool-2026-03-01"],
        tools=tools,
        messages=messages,
    )
    messages.append({"role": "assistant", "content": response.content})
    advisor_called = advisor_called or any(
        block.type == "server_tool_use" and block.name == "advisor"
        for block in response.content
    )
    if response.stop_reason == "pause_turn":
        continue
    if response.stop_reason != "tool_use":
        break
    results = run_your_tools(response.content)
    if results:
        messages.append({"role": "user", "content": results})
    if turn == NUDGE_TURN - 1 and not advisor_called:
        messages.append({"role": "user", "content": NUDGE_TEXT})
```

On `pause_turn`, re-sending lets the API complete the pending server tool. Any other stop reason except `tool_use` ends the loop, and `MAX_TURNS` caps it at 10 iterations. The reminder follows the tool results, before assistant turn 2.